Connectors are the components of a Claude plugin that link Claude to a user's tools. With a tool connected, Claude can pull what it needs in the middle of a workflow and write results back. The user can direct Claude to search broadly across a connected tool or to look in one specific place, depending on what the workflow needs. Connectors are optional: a plugin works without them, and the user then uploads data manually or describes the situation.